Lyrenth's shared cache is the layer through which the Lyrenth plugin resolves its page reads, according to the plugin's listing in the Claude marketplace. The listing says that a page many agents want is therefore served "without hammering the origin", the origin being the site that hosts the page. Lyrenth itself turns public URLs into clean Markdown documents.